Logging, the Model Context Protocol (MCP) feature for sending server log messages to clients, was deprecated by SEP-2577 (created 2026-04-14), in part because standard logging mechanisms overlap with it. The proposal names two: stderr for stdio transports and OpenTelemetry for structured observability. It describes them as mature, widely adopted and better suited to logging than an application-protocol channel.